**Question:** Training data for a Claude fine-tune on legal summaries. What goes in each example?

**Answer:** Two things: the original legal document and your corrected summary of it. The examples come from failures. Begin by gathering the instances where Claude produced an inadequate summary, such as one that left out a critical legal detail. Then compile those problem cases into a dataset, placing each source document next to the summary as you corrected it. The pairing is what teaches Claude the behavior you want when it is retrained on the data. Note that fine-tuning, the retraining step that uses this dataset, is currently available only through Amazon Bedrock.